**`default_config` and the policies that apply when it names none**

`default_config` (`defaultConfig` in Java and PHP, `DefaultConfig` in C# and Go) is the toolset field where you set a permission policy in Claude Managed Agents on Amazon Bedrock (beta). When it holds no policy, a default applies:

- The agent toolset (the built-in tools) and MCP toolsets get `auto`, under which a call can run unapproved, wait for approval, or be denied.
- Where `auto` isn't available, those toolsets get `always_ask`, and each call waits for you.
- The memory toolset gets `always_allow`, so the agent writes and deletes memories without approval.